**Fresh laptop, brand new to the Claude API. What has to be in place so I can follow Anthropic's customer support agent tutorial?**

Two prerequisites and three Python packages. You need Python 3.10 or later, plus a Claude API key set as the `ANTHROPIC_API_KEY` environment variable. Then install the dependencies:

```bash
pip install anthropic streamlit python-dotenv
```

Check your interpreter version before installing, since anything older than 3.10 falls short of the requirement. With that setup done, the guide takes you through building a customer support chatbot with Claude that answers product questions, stays on topic and generates quotes through tool use, with car insurance as its example.